**`error_code()` on API errors in the Claude API Rust SDK**

`error_code()` is a method on an API error in the Claude API Rust SDK (the `anthropic` crate). It identifies a specific failure and returns an `Option`, so the comparison wraps a reference to the expected code in `Some(&...)`. The codes are values of `anthropic::error::ErrorCode`, one of which is `EnforcedSpendLimitReached`. In the example, `error` is the value inside `CallError::Api(error)`.

```rust
if error.error_code() == Some(&anthropic::error::ErrorCode::EnforcedSpendLimitReached) {
    eprintln!("Spend limit reached: {error}");
}
```